For a company whose deployments are AWS-native and that wants Claude Code charges to come pay-as-you-go through AWS, the matching option is Amazon Bedrock. The company keeps working with AWS tools: Cost Explorer for tracking cost, plus CloudTrail and IAM policies as enterprise features. Developers can authenticate with AWS credentials or an API key, and the option spans multiple AWS regions.